**Must I pay for the whole job to run again because Claude put `summary.csv` in `$OUTPUT_DIR/tables/` and I got nothing back?**

Rerunning isn't necessary. Claude's code execution tool returns only files at the top level of `$OUTPUT_DIR`, the output directory of each Bash call. Files written elsewhere aren't returned, but they stay in the container. Reuse the container by passing the earlier response's container ID, and ask Claude to copy the file (Python SDK):

```python
followup = client.messages.create(
    model="claude-opus-5-6",
    max_tokens=4096,
    container=response.container.id,
    messages=[{
        "role": "user",
        "content": "Find summary.csv, copy it to the top level of $OUTPUT_DIR, and list that directory in the same command.",
    }],
    tools=[{"type": "code_execution_20250825", "name": "code_execution"}],
)
```

This works only before the container expires; referencing an expired container returns an error.